**The fix will take me an hour and the agent is still taking work. Options?**

*Risk detection flagged it this morning on our self-hosted Claude Managed Agents deployment. I don't want it active while I sort things out.*

Pause it. A pause is how you stop a flagged agent ahead of the fix: every running session is stopped, and new sessions are blocked. You'll find **Pause agent** on the page with the agent's findings.

Know the cost before you confirm. Pausing also ends the sandboxes of all the agent's sessions, which means every session and not only the flagged one or the running ones. Those sandboxes do not come back when you resume the agent.